Managing approvals, cards and accounting across a company is described as something admins can do, in addition to the more general tasks of analyzing spend and handling receipts, expenses, bills and more. These claims come from the Claude marketplace listing for Ramp, which tells users, "Connect your Ramp account to analyze spend and handle receipts, expenses, bills and more."